**Q: What wording triggers the TRES header-fixing skill in Claude Code?**

The skill is `tres-upload-tx-header-validation`, part of the TRES Finance plugin for Claude Code, and its description lists these trigger phrases: "fix my CSV headers", "bulk transaction upload failed", "missing required columns", "validate TRES upload CSV" and "transaction CSV template headers". The description says its triggers "include" these five phrases. All of them point to the same task, which is building, fixing or validating the header row of a TRES manual transaction or sub-transaction upload CSV. The skill deals only with header names, and it leaves row values and the upload workflow uncovered.